**My notes say `relaunchEnforcementHours` in Claude Desktop defaults to 1 hour and can't be pushed by MDM. Are they current?**

Both notes are out of date as of Claude Desktop v1.46388.1, released 2026-09-04. That release made `relaunchEnforcementHours` settable from device management (MDM) in addition to served configuration, meaning configuration delivered by a bootstrap URL. It also changed the default that applies when no configuration tier sets the key, from 1 hour to 24 hours. If you want 1 hour on v1.46388.1 or later, set the value explicitly. For MDM the flat key name is `relaunchEnforcementHours`, and in nested served JSON the path since that release is `lifecycle.relaunchEnforcementHours`.